Five steps lead from a company name or domain to a finished account plan. Claude first researches the account in full, then maps its stakeholders, then analyzes engagement. A web search follows as a supplementary step, and the work ends by synthesizing everything into one structured plan. That sequence is the process defined by `generate-account-plan`, a command of the Common Room plugin in Anthropic's anthropics/knowledge-work-plugins repository.